**Shell already has `ANTHROPIC_ENVIRONMENT_KEY` exported, and I also pass `--environment-key` to `ant beta:worker poll`. Which one wins?**

The flag. `ant beta:worker poll` is the `ant` CLI's worker for self-hosted Claude Managed Agents environments, and `--environment-key` overrides whatever key the variable holds. The variables are fallbacks: the command reads `ANTHROPIC_ENVIRONMENT_KEY` when the key flag is absent and `ANTHROPIC_ENVIRONMENT_ID` when `--environment-id` is absent.

With both exported, neither flag is needed:

```sh
export ANTHROPIC_ENVIRONMENT_ID=env_...
export ANTHROPIC_ENVIRONMENT_KEY=sk-ant-oat01-...
ant beta:worker poll --workdir /workspace
```

The key is the environment key generated in the Console on the environment's page. To try a different one for a single run, add `--environment-key` and leave the exports alone.